**A turn span inside another turn span**

*Pretty sure I found a bug: `anthropic.session.turn` is nested under another `anthropic.session.turn` in my Claude Managed Agents trace. Duplicate export?*

Nesting like that is expected. A session can have several threads when multiagent orchestration is on, and a turn on another thread can appear in the OpenTelemetry trace as a turn span inside the first turn's span, with a model request of its own:

```text
anthropic.session.turn
  anthropic.model_request
  anthropic.tool_use bash
  anthropic.session.turn      (another thread)
    anthropic.model_request
  anthropic.model_request
```

To separate the threads, group spans by `gen_ai.conversation.id`, which holds the session thread ID. A true duplicate delivery is different: it repeats the same trace ID and span ID.